**Gateway authentication and Azure admin consent**

Gateway authentication for the Claude Office add-in is token-based: the add-in presents a token to the organization's LLM gateway and does not rely on Microsoft Entra for it. As a result, the gateway path of the claude-for-msft-365-install setup wizard does not need Azure admin consent. The exception is when the admin also opts into per-user config, in which case consent is needed.